Several calls in a print shop's job-proofing tool pass one argument too many after an upgrade to Go SDK v2 (Claude API version 2026-10-21). The tool uses Claude Managed Agents (beta), and each failing call is a union constructor, a helper that builds one variant of a union type.

These helpers survive because they take other arguments besides `type_`. The `type_` argument could hold only one value and is dropped, so remove it from calls to these five:

- `BetaManagedAgentsEventParamsOfUserToolConfirmation`
- `BetaManagedAgentsEventParamsOfUserDefineOutcome`
- `BetaManagedAgentsDeploymentInitialEventParamsOfUserDefineOutcome`
- `BetaManagedAgentsMultiagentRosterEntryParamsOfBetaManagedAgentsAgents`
- `BetaManagedAgentsMultiagentRosterEntryParamsOfBetaManagedAgentsAdvisors`

The last two have a second complication. The latest Go SDK version spells them without the final `s`, ending in `BetaManagedAgentsAgent` and `BetaManagedAgentsAdvisor`, while older v2 versions keep the letter. If Go calls either one `undefined`, try the other spelling.